Someone who wants to make a significant change to the Model Context Protocol (MCP) writes up what the feature is, in a short technical specification, and why it should exist, in a rationale. The document that holds both is called a Specification Enhancement Proposal, or SEP. For major protocol changes, the SEP is the primary mechanism that MCP uses.